**How to set up a first Zoom App with npm**

These steps follow the quick start in the `zoom-apps-sdk` skill, part of the partner-built Zoom plugin in Anthropic's knowledge-work-plugins repository. A Zoom App is a web app that runs inside the Zoom client using the Zoom Apps SDK.

**Step 1: Meet the prerequisites.** The skill lists six:

- The app is configured as the "Zoom App" type in the Zoom Marketplace.
- You have OAuth credentials (Client ID and Secret) with Zoom Apps scopes.
- You have a web application; Node.js with Express is recommended.
- Your domain is on the Marketplace domain allowlist.
- Local development uses ngrok or an HTTPS tunnel.
- The backend server runs Node.js 18+.

Authorization in the SDK uses In-Client OAuth with PKCE, so no browser redirect is involved.

**Step 2: Install the SDK.** The skill recommends npm for framework projects. Vanilla JavaScript pages can instead load `https://appssdk.zoom.us/sdk.js` from the CDN.

```bash
npm install @zoom/appssdk
```

**Step 3: Configure it.** Await `zoomSdk.config()`, passing the capabilities the app will use and a version.

```javascript
import zoomSdk from '@zoom/appssdk';

const configResponse = await zoomSdk.config({
  capabilities: [
    'shareApp',
    'getMeetingContext',
    'getUserContext',
    'openUrl'
  ],
  version: '0.16'
});

console.log('Running context:', configResponse.runningContext);

const context = await zoomSdk.getMeetingContext();
console.log('Meeting ID:', context.meetingID);
```

**Step 4: Read the results.** The `runningContext` field of the response reports where the app is running, with values such as 'inMeeting', 'inMainClient', 'inWebinar' and 'inImmersive'. The object returned by `getMeetingContext()` carries the meeting ID in `meetingID`. In the skill's full example, these calls sit inside an `init()` function wrapped in try/catch, so that running outside Zoom leads to a demo mode.